A data engineer runs two things on Claude Fable 5.1: a plain function-calling service that looks up orders, and an agent that repairs broken pipelines through bash and a text editor over many turns. After the switch from an earlier model, the order service behaves as before, but the repair agent now inspects config files one per turn.

The split matches a known trait. Claude Fable 5.1 may issue fewer parallel tool calls (several calls in one response) than earlier models. It shows most in long agent loops where the next reads are implied and never spelled out: custom coding agents, bash and text editor harnesses, and computer use. Standard function calling is unaffected, so the order service needs no change.

For the repair agent, the fix is prompting: add an instruction telling Claude Fable 5.1 to batch independent tool calls in the agent loop.